**Q: If `tasks/update` and `tasks/cancel` are ack-only in the MCP Tasks Extension, should my server just acknowledge everything, even a bogus task ID?**

No. SEP-2663 (the MCP Tasks Extension proposal, created 2026-04-27) says servers SHOULD still return errors for clearly invalid requests to these two methods, such as one with an unknown `taskId`. For an invalid or nonexistent `taskId`, the JSON-RPC code is `-32602` (Invalid params).

Ack-only means that a successful call avoids a synchronous read of task state. It was never meant to hide problems that the server can spot when the request arrives. An immediate error tells the client sooner that something is wrong, instead of leaving it to work that out from later `tasks/get` polls. The proposal is a Final historical record, and the current MCP specification has the authoritative rules.